**Q: My MCP server's auth token gets rotated during long conversations. How do I update the one that the message thread saved?**

There is no saved token to update. A Messages API message thread (beta) keeps the conversation, but the API stores neither MCP server URLs nor MCP tokens, and it doesn't store the container `id` either. You therefore include `mcp_servers` on every request of the thread that uses MCP servers, and `container` on every request that uses a container, continue requests included.

For rotation, put the current token in each request. `mcp_servers` is a fixed field that has to match across the thread, but each server's authorization token is exempt from that check. Changing anything else in `mcp_servers`, or the `skills` in `container`, returns a 400 `thread_fingerprint_mismatch`.